A contractor inherits a library's book-recommendation kiosk with a Claude credential stored in an unlabeled environment variable. Nobody remembers which workspace, or even which organization, it belongs to.

A response from the Claude API answers both questions through its headers. The `anthropic-workspace-id` response header holds the ID of the workspace that the request's credential resolved to:

```
anthropic-workspace-id: wrkspc_01AbCdEfGhJkLmNpQrStUvWx
```

The `anthropic-organization-id` response header holds the ID of the organization that the credential belongs to. The contractor makes a call with the kiosk's credential and reads those two headers by name. The workspace header is returned even when the workspace is the organization's default one, so the check works without anyone ever having set up a separate workspace for the kiosk.